The guided setup for the Linear × Claude Managed Agents quickstart (anthropics/claude-quickstarts) is three commands:

```bash
cd managed-agents/linear
bun install
claude "walk me through setting this up"
```

The last command has Claude read the project's `skill.md` and drive the rest. Claude walks through the Linear OAuth app, the agent and webhook, the env vars, and `bun run dev`, taking them in the order that works.